# Review notes on a draft team wiki page about Claude Code session links

A team that recently upgraded from an individual plan to a Team plan drafted four statements about sharing Claude Code cloud sessions and Remote Control sessions (local sessions continued from another device). Each statement needs a correction.

> "Anyone we send the link to can read the session."

This is too broad. A link won't open when the session's visibility is **Private** or when the recipient isn't signed in to claude.ai. A **Team** link, which is what Enterprise and Team plans offer besides **Private**, also won't open for someone outside the sharer's organization.

> "Public links we shared before the upgrade keep working as they did."

Rewrite this one. When someone shares a **Public** link and then upgrades their plan to Team or Enterprise, the link follows the rules for Enterprise and Team accounts. People who opened it earlier may find that it no longer opens.

> "The Share cloud sessions setting only matters for cloud sessions."

The name is misleading here. **Share cloud sessions**, found in **Organization settings > Data and privacy**, has to be on for sharing Remote Control sessions as well. An organization Owner is the person to ask.

> "If a session shows Private, just share it again."

Add the exception. Anthropic can turn off a link, for example following an abuse or copyright review. The session then appears as **Private**, a new attempt to share fails with "Couldn't share this session. Try again.", and the link can't be restored.